An IT director remembers that her team signed off on a security safeguard for the company's Claude organization, but the sign-off no longer shows. Each administrator she asks denies having removed it.

They may all be right. Anthropic's Compliance API has one activity type for these sign-offs, called attestations: `org_security_control_attestation_updated`. It records that the organization's attestation for a security control was recorded, changed, renewed or cleared by an administrator, or that it was ended automatically. An entry of this type therefore does not always reflect an administrator's action. She lists the entries from the activity feed:

```http
GET /v1/compliance/activities?activity_types[]=org_security_control_attestation_updated
```

Because a single type covers all five events, the filter cannot narrow them further by name. She reads the returned activities and keeps paging until `has_more` is `false`.